UST, a digital transformation company that builds and runs technology for banks, telecoms, healthcare organizations, and manufacturers, adopted Claude in two stages, according to the UST case study on claude.com. It first proved Claude inside its own engineering organization. It now embeds Claude into the systems that it builds and runs for clients, with UST CarePath, UST IntelliOps, and UST FinX given as examples.